**A coworker insists that an MCP tool returning a single number must put it inside an object. True?**

It was true before SEP-2106, the Model Context Protocol (MCP) proposal created on 2026-01-06, when `structuredContent` (a tool's structured result) had to be an object. The demo tool `get-count`, added to the `everything` server for that proposal, returns a raw number with no wrapper. Its `outputSchema`, which validates the result, is `z.number()`, a primitive type at the root, and its `structuredContent` is the direct primitive `42`.

Older clients may still reject a non-object value, so SEP-2106 requires a server returning a primitive or array to also emit a `TextContent` block containing the serialized JSON. The proposal has Final status as a historical record, and the current MCP specification is authoritative.